Login-only SSO is a single sign-on configuration for a Claude Enterprise organization in which signing in does not create accounts. Under it, users must be invited manually. An organization migrating Claude Code developers from Claude Console to Claude Enterprise should therefore enable JIT (just-in-time) or SCIM provisioning before directing those developers to log in.